A team builds another agent next month on its self-hosted Claude Managed Agents server. Will that agent's sessions be checked for behavior such as credential misuse or data exfiltration? They are reviewed automatically if the daily review was enabled for every agent. That coverage of future agents is why enabling risk detection for all agents is recommended.